**Questions and answers about Clio and published usage insights**

*What is Clio?*
It is a system Anthropic uses for aggregated, privacy-preserving data analysis. With Clio, Anthropic can follow important trends and behaviors in the use of its products without giving up individual privacy or customer confidentiality.

*Do insights about usage ever leave Anthropic?*
They may. To further its mission, Anthropic may share insights on how its AI systems are being used with outside audiences or the general public. Those insights are aggregate and privacy-preserving.

*Could one person's habits be picked out of a shared insight?*
Clio guards against that with aggregation thresholds. Under them, every insight has to reflect a meaningful diversity of users and inputs, which works against identifying the specific usage patterns of any individual.

*How did Anthropic check that outputs are free of private details?*
It put Clio through extensive testing, auditing and benchmarking. The aim was to validate that no identifiable private information appears in Clio's outputs when the system is used for research or for analyzing product usage in aggregate. That validation is stated for those purposes specifically.

*Is there a use of Clio that works differently?*
Yes. A different version supports Anthropic's safety systems. Results from its runs can be linked to individual accounts, and strict access controls limit viewing to a small number of authorized staff.

*Where are the technical details published?*
Anthropic's research paper on Clio explains the architecture and reports the privacy evaluations. The same paper describes the version of Clio that Anthropic uses to improve its safety systems.